The matter-workspace skill in Anthropic's corporate-legal plugin (claude-for-legal repository) manages per-client matter folders, and two tasks fall outside it. It does not run a conflicts check: conflicts are the job of the practitioner or firm, and the intake interview for a new matter captures only what the user declares. It also does not enforce retention. Closing a matter archives the folder and does not delete it, and retention policy is out of scope for the skill.